# Channel or DM: Where to Hand Claude Tag a Task

Claude Tag runs under different accounts depending on the Slack conversation, so the place you ask determines which tools and repositories the session can reach.

**Ask in a channel or group DM when the work should use the organization's setup.** In channels, and in group DMs that include Claude, it acts with service accounts of its own instead of as a user. An organization Owner provisions them: the Claude app for Slack, the Claude GitHub App for GitHub, and a service account in every other tool that has been connected.

**Stay in the channel but allow your connectors when the task needs something only you have connected.** For a task you give it in a channel, Claude can draw on your personal claude.ai connectors as well. This does not happen automatically; Claude uses them only after you allow it.

**Send a one-to-one DM when the work belongs on your own account.** If you have connected a Claude account, a private conversation with `@Claude` runs on your claude.ai account with your personal connectors. This option disappears if an Owner has turned DMs off for the organization.

**Check repository access before asking for a pull request in a DM.** A DM session can work only with repositories connected on your own account, so a repository that is not connected there is out of reach. The author on the resulting pull request is still the Claude GitHub App, exactly as it would be from a channel, so moving to a DM does not put the pull request under your name.